**My custom tool takes a while. If the server gives up on the call first, can I overwrite the outcome by sending my real result afterward?**

No. In Claude Managed Agents with async tools (beta), the server closes a call to one of the agent's custom tools by writing the result itself: a `user.custom_tool_result` event with `is_error` set to `true`. Whatever you send for that call later has no effect on it. You might still see activity, though, because the thread can switch to `running` and then go idle again after your late answer. That status change doesn't mean your result reached the call. In Java and PHP the flag is `isError`, and in C# and Go it is `IsError`.